**Q: I set `token_lifetime_seconds` on an `anthropic_federation_rule` a while ago. Deleting the line resets it to one hour, and tokens always last the full configured time, right?**

Neither holds. In the Anthropic Terraform provider (public beta), this optional argument sets the lifetime of access tokens minted via the rule. It accepts 60 to 86400 and defaults to 3600 (1 hour), but removing it from the configuration keeps the current value. To return to an hour, set 3600 explicitly.

Minted tokens are also capped at `max(60, min(this value, 2 × remaining assertion validity))` seconds. With a setting of 3600 and an assertion that has 300 seconds of validity left, the cap is 600 seconds. With 10 seconds left, it is 60.